The recipe card Claude made for Noor, a wedding photographer, is accurate but looks like any stock template. She wants something worth framing, and asking Claude to "make it nicer" hasn't described what she means.

Claude can opt for generic designs by default, so Noor has to guide it toward her quality bar. She can reference the standard she is aiming for: "make this look like work from a top design agency." She can frame the task through an expert perspective: "approach this as an experienced designer would." A third option is asking Claude to grade its own output against quality criteria. Reaching her preferred design can take iteration; when a draft feels basic, she pinpoints what is missing and asks for targeted improvements.